Claude Code users who run Claude 4.5-generation or newer models through Google Vertex AI got tool search back in release 2.1.221. The changelog lists the item as an improvement, with the wording "Improved tool search on Google Vertex AI: re-enabled for Claude 4.5-generation and newer models".